Before adding anything to Claude, Kenji, the only developer at a language-tutoring startup, likes to know what comes in the package and where it connects. The founder has asked him to look over a plugin for reading ad results.

Hermoso Ads Reporting, made by Hermoso AI, includes four items. The first is a connection that shares the plugin's name, Hermoso Ads Reporting, and connects to app.hermoso.ai. The other three are components:

- `ads-report` pulls one performance report across the user's own connected ad accounts.
- `campaign-analyst` turns the last 14 days of campaign results into what to scale, pause, fix and test.
- `site-analytics` reads the user's website analytics.

Kenji notes app.hermoso.ai as the destination and tells the founder that the plugin is read-only and requires a Hermoso account, which is free to start.